**Design note: shutting down Managed Agents work on Claude Models on Google Cloud (Anthropic managed)**

*Context.* A team runs Managed Agents through the SDK client for Claude Models on Google Cloud (Anthropic managed), the Anthropic-operated Claude API reached through a Google Cloud project. It has running sessions and deployments, which perform scheduled runs. A service account holding `roles/claude.user`, the role that a calling identity needs on the project, created all of them. That service account is being retired.

*The tempting plan.* Remove the role and assume the agents halt.

*Why it fails.* The platform checks access at the moment a session or deployment is created. It does not check again during execution. A session already underway continues after its creator loses access, and a deployment keeps firing because scheduled runs do not re-verify the creator's permissions.

*The plan adopted.* Each kind of resource gets an explicit stop.

| Resource | How to stop it | Afterwards |
|---|---|---|
| Running session | Send a `user.interrupt` event with no other event alongside it | When the session is `idle`, archive or delete it |
| Deployment | Pause it or archive it | No further step is needed to stop it |

The retirement checklist therefore has three items: pause or archive the deployments, interrupt the sessions and clean them up once idle, and revoke the role so that the account fails the access check on new sessions or deployments.

*Related constraints.* Two platform limits also shape the team's agent architecture. MCP tunnels are unavailable here. Self-hosted workers must be written by the team, because the pre-built workers and the usual environment-key steps do not apply on this platform.